**Q: Which meeting events does the Zoom plugin's webhook example route, and how does it tell which meeting they belong to?**

Once the signature passes, the "Meeting Details with Event Subscription" example in the Zoom plugin (anthropics/knowledge-work-plugins) pulls `event` and `payload` out of the request body. The meeting ID comes from `payload.object.id`, converted to a string. A switch statement then covers four events: `meeting.started`, `meeting.ended`, `meeting.participant_joined` and `meeting.participant_left`. Anything else is simply logged as unhandled.

```javascript
const { event, payload } = req.body;
const meetingId = String(payload.object.id);

switch (event) {
  case 'meeting.started':
    await handleMeetingStarted(meetingId, payload);
    break;
  case 'meeting.ended':
    await handleMeetingEnded(meetingId, payload);
    break;
  case 'meeting.participant_joined':
    await handleParticipantJoined(meetingId, payload);
    break;
  case 'meeting.participant_left':
    await handleParticipantLeft(meetingId, payload);
    break;
  default:
    console.log(`Unhandled event: ${event}`);
}
```